**If someone upgrades a tagged claude.ai project to the new projects experience, do I have to tag it all over again?**

Usually not. The upgrade archives the classic project and creates an upgraded project, which normally receives the classic project's tags.

The exception depends on the date. A project upgraded on or before November 30, 2026, might need its tags added again, so check those projects. When you re-add tags through the beta project tag endpoints, send the upgraded project's ID. Using the classic ID would put the tag on the archived classic project only, and the upgraded project would still be missing it.